**Resuming the Connect an authorization server dialog in Claude Tag**

The **Connect an authorization server** dialog in Claude Tag can be closed after **Register server** and picked up later. The audience address remains registered in the meantime and counts toward the organization's limit of 5 gateways. To return to the second step, open the dialog again, enter the same **Token endpoint** and **Issuer URL**, and reselect the subject check checkbox. Avoid **Add to bundle** on that address's row in the **Gateways** table: it connects the address as a gateway, and the server can't be connected afterward.